**Q: I've just started reading reports from Anthropic's Clinical Trial Forecast skill. I assumed the heart of each one would be how the trial's expected effect is worked out from earlier data. Is that right?**

Yes. The skill's style guide (`prompts/STYLE_GUIDE.md` in the `anthropics/life-sciences` repository) calls the derivation of the forecast trial's effect from the earlier data the "centre of gravity" of the report. That applies to three parts: the Summary, the narrative and the appendix. For this derivation, Claude is told to lay out three things in full: the evidence, the alternatives that were considered, and how sensitive the estimate is to each step.